A .NET architect is starting a fresh invoicing service and has decided the project should treat each PDF as a tree of objects that code can open and change. She has heard DevExpress has a newer PDF library and wants Claude's help to target that one.

The DevExpress Office & PDF File API plugin in the Claude marketplace includes `devexpress-office-file-api-pdf-new` for this purpose. The skill is for creating, loading, modifying, securing and printing PDF documents with the new DevExpress.Docs.Pdf API, which the listing describes as "a modern object-oriented DOM approach for .NET." DOM stands for document object model. The plugin's summary labels its new PDF area as CTP and lists legacy PDF separately. The plugin's other PDF skill, `devexpress-office-file-api-pdf`, works with the DevExpress PDF Document API.